tcolorbox is the LaTeX package to name when asking Claude for course materials with a polished, publisher-quality look. It produces colored theorem and example boxes in place of standard LaTeX rectangles, and it gives control over colors, borders, rounded corners and spacing. That control makes the materials look professionally typeset. Tell Claude explicitly in the prompt to use tcolorbox for these boxes.